**Q: Prior auth skill can't save its decision output. What's it supposed to do?**

In Anthropic's anthropics/healthcare repository, the Prior Authorization Review skill covers this case in Subskill 2 (Decision & Notification), the stage that writes the decision record and the provider letter. On a file write error, Claude is instructed to display the following, where `[message]` stands for the error text:

```
Cannot write decision files - Error: [message]
```

Claude then suggests checking three things: that the output directories exist, write permissions, and disk space. Finally, it asks the user whether to retry. The files that this stage writes are `waypoints/decision.json` and `outputs/notification_letter.txt` or `.pdf`.